**Usage and cost reports in Anthropic Python SDK 2.21.0 and 2.23.0**

The usage and cost reports grew in two December 2026 releases of the Anthropic Python SDK. Version 2.21.0 (2026-12-14) added chat and session tags to the reports and put Claude Meetings in their product filter. Version 2.23.0 (2026-12-18) extended that product filter again, this time with Claude Science.